# Design note: turning a recurring documentation check into a saved workflow

**Situation.** A team checks the claims in its product documentation against reference files before each release. There are hundreds of claims, and the check repeats.

**Choice.** The team uses a Claude Code dynamic workflow, in which Claude writes a JavaScript script that coordinates subagents and the `Workflow` tool runs it. A workflow is preferable to a single agent or to subagents under any of three conditions: the work exceeds one context window, verification must not be skipped, or the process recurs. This job meets all three. The tradeoff is token use, which is substantially higher with many subagents.

**Structure.** The script follows fan-out plus adversarial verification: extract the claims, verify them in parallel, challenge the confirmations, and compile a report. Documentation is one of several claims-versus-sources problems that fit, alongside reports and marketing copy.

**Development.** Early runs happen in the Claude Code CLI. The `/workflows` command shows runs interactively, and a version that the team likes can be saved from there with a keystroke.

**Sharing.** The script exists as a file on disk, so teammates can read and edit it. It is stored in the project directory below and committed:

```text
.claude/workflows/
```

From then on, any teammate or agent working in the project can re-run that orchestration by name.

**Later uses.** The extract, verify, challenge, compile sequence also transfers to content migrations, to triage queues, and to problems where many things are ranked by judgment, so the team can treat the saved script as a starting point for such jobs.